An outbound proxy sits between a museum's internal scripts and the internet, and its maintainer must write one rule for the calls that pull Claude organization activity: which host, which path prefix, and which headers must pass through untouched.

The Compliance API has a regular shape that makes the rule short. Every endpoint lives under `/v1/compliance/*`, and every request takes the `anthropic-version` header. An organization that holds a Compliance Access Key or an Admin API key sends requests to `https://api.anthropic.com` and passes the key in the `x-api-key` header:

```bash
curl --fail-with-body -sS \
  "https://api.anthropic.com/v1/compliance/activities?limit=1" \
  -H "x-api-key: $ANTHROPIC_COMPLIANCE_ACCESS_KEY" \
  -H "anthropic-version: 2026-10-21"
```

The proxy must forward both headers. This host-and-key pattern does not apply to Claude Platform on AWS or Claude Models on Google Cloud (Anthropic managed) organizations, which don't create these keys and use their platform's credentials and base URL.